**Dependencies of Anthropic's xlsx skill**

Anthropic's xlsx skill relies on three pip packages and one application. The packages are `openpyxl`, `pandas` and `markitdown`; they come preinstalled, and Claude is to install one only if an import fails or the command is missing. The application is LibreOffice, whose command is `soffice`. It is auto-configured for sandboxed environments through `scripts/office/soffice.py`.